**Stalled API stream handling in Claude Code**

Stalled API stream handling was improved in Claude Code 2.1.105 (April 13, 2026). When a stream delivered no data for 5 minutes, Claude Code aborted it and retried the request in non-streaming mode. This replaced the earlier outcome, in which a stalled stream could hang indefinitely.